# Exercise: predict the trace before you open it

An application starts a span named `answer_question` and calls the Messages tool runner, the Anthropic SDK helper that runs your tools and sends Claude the results. OpenTelemetry tracing is on for both the SDK and the Claude API, in Full content mode. During the run, `claude-sonnet-5` uses web search, asks for the custom tool `get_weather`, and then gives its answer.

**1. What are the direct children of `anthropic.messages.tool_runner`?**
There are three, in order: an `anthropic.messages.create` client span, `anthropic.custom_tool_use get_weather`, and a second `anthropic.messages.create` client span. The tool runner span itself sits under the root, `answer_question`.

**2. Why did web search not start a new request when `get_weather` did?**
The API runs web search itself, so `anthropic.tool_use web_search` appears inside the first server span, between two `anthropic.model_request` spans. A custom tool is run by the tool runner. The first request ends when the model asks for it, and a second request delivers the result.

**3. How many model requests does the trace show?**
It shows three: two in the first server span and one in the second.

**4. Where is the final answer?**
Open the second `anthropic.messages.create` server span and read `gen_ai.output.messages`. The same span has that request's messages in `gen_ai.input.messages` and the system prompt in `gen_ai.system_instructions`.

**5. Does adding the token usage on every span give the cost of the run?**
It does not. Each request reports its usage on several of its spans, so the total would include the same tokens repeatedly.